Streaming and polling are the two ways to track an outcome (work graded against a rubric) in Claude Managed Agents (beta). Streaming means reading the session's standard event stream and watching for `span.outcome_evaluation_end`, which carries the `result` of a grading round. Polling means retrieving the session and inspecting its `outcome_evaluations` field. A streaming client should remember that the event can report `needs_revision`, in which case the session is still running.